**Questions and answers: finding funders with /funder-and-grant-research**

*Which Claude for Nonprofits skill helps me decide which funders to approach?*
Use `/funder-and-grant-research`, one of the fundraising skills in the Claude for Nonprofits plugin for Claude Cowork.

*What kinds of funders does it look for?*
It finds foundations, companies, agencies and individual donors that give to causes like yours. It also finds open grants you can apply for, and it cites each funder's website for the eligibility requirements and the deadline.

*What do I have to provide?*
Three things: a description of the program you are raising money for, the types of funders or funding opportunities you want, and your list of current funders. The last item lets Claude skip anyone who already funds you. Claude reviews your documents before it asks any questions.

*What does a request look like?*
"Can you find funders that fit [program name], and skip anyone who already funds us? I want a short list so I can decide who to approach first." The result can be a short list of prospects with the strongest fit at the top.

*What happens when Claude can't verify something?*
It tells you when it can't confirm a deadline or a grant amount. Review those details, and ask the funder directly about any that its website doesn't show.

*Can I plan my calendar straight from the list?*
Check it first. Open the source link for every funder, compare Claude's summary with the website, and remove any funder where the two don't match. Confirm each deadline on the funder's own site as well, because deadlines and priorities change.